Oleksandr administers Claude Desktop at an engineering firm where Claude runs through Amazon Bedrock. Staff log in with Microsoft Entra ID through their operating system's account broker, but on some machines that broker is absent or breaks, and he wants those people to have another way to finish logging in. His setup is Claude Desktop on third-party (3P), in which Claude runs through a provider that the organization chooses, like Amazon Bedrock. Since the week of December 14–18, 2026, 3P admins can have sign-in continue in the browser if the broker is missing or fails. The option applies when people sign in with Microsoft Entra ID through that broker to the organization's LLM gateway or to its proxy for Amazon Bedrock. Oleksandr's staff sign in to the firm's Bedrock proxy, so it covers them.